**Not sure the tools I ticked plus my instructions add up to the behavior I want. Must I deploy the agent to find out?**

You can find out inside the Claude Console. For Claude Managed Agents (beta), the Console includes an inline session runner, a built-in way to start a test session directly once the agent is configured. It is the fastest way to check that your system prompt and tool selection produce the behavior you expect. Suppose your prompt tells the agent to summarize before it acts: start a test session, send a message, and see whether it does so. If it doesn't, adjust the prompt or the tools and test again.